The change ticket at a piano rental business is marked done, but a teammate skimming the logs spots a line containing the word "failed." It appeared right after the certificate swap for Claude's connection to the instrument inventory, and nothing about a successful load comes later.

The ticket should be reopened. On a Claude Enterprise MCP tunnel with your own server certificate, `reload cert failed` in the `mcp-proxy` log, with no reload after it, means the proxy still serves the old certificate. The renewal hasn't taken effect, so the old expiry date still applies, and requests fail when that certificate expires.

The fix is to correct the files, `tls.crt` and `tls.key`. The line to look for afterward is `TLS certificate reloaded`, which appears within 2 minutes of writing the files.